**Q: Claude Code says a managed settings document couldn't be parsed. How do I tell which file or policy it means?**

Read the text before the message `Managed settings document could not be parsed as a JSON object`, which identifies what failed. It is one of these:

- The path of `managed-settings.json`, such as `/Library/Application Support/ClaudeCode/managed-settings.json`, or of a drop-in file under `managed-settings.d`
- The macOS managed preferences profile, shown as `per-user managed preferences` or `device-level managed preferences`
- The Windows registry value, shown as `Registry: HKLM\SOFTWARE\Policies\ClaudeCode\Settings`

The machine's administrator then fixes that document so it parses as a JSON object, or removes the file, profile, or registry value.